**To keep my agent off the web, I figure I have to drop the built-in toolset entirely. True for Claude Managed Agents with Ruby?**

Not true. Keep the built-in toolset, `agent_toolset_20260401`, and switch off the two web tools individually through its `configs` array:

```ruby
agent = client.beta.agents.create(
  name: "Data Cleaner",
  model: :"claude-opus-5-6",
  tools: [{
    type: "agent_toolset_20260401",
    default_config: {permission_policy: {type: "auto"}},
    configs: [
      {name: "web_fetch", enabled: false},
      {name: "web_search", enabled: false}
    ]
  }]
)
```

Each `configs` item names one tool and sets its `enabled` flag. That same toolset hash can hold `default_config`, used above to choose the `auto` permission policy. Set `enabled` to true on `web_fetch` or `web_search` only when the job as described needs the web; for a general-purpose or open-ended job, leave both off.